**Q: Which DCF inputs does the initiating-coverage template want spelled out?**

Four key assumptions appear under DCF Analysis (discounted cash flow) in the report template of the initiating-coverage skill, part of the equity-research plugin in Anthropic's anthropics/financial-services repository. They are revenue growth expressed as a compound annual growth rate (CAGR) over 2025-2029, the terminal growth rate, the weighted average cost of capital (WACC), and the terminal-year EBITDA margin. The template lays them out with placeholders:

```
Revenue Growth (2025-2029):         XX% CAGR
Terminal Growth Rate:               X.X%
WACC:                               X.X%
Terminal Year EBITDA Margin:        XX%
```